`available_tools_limit_exceeded`, `tool_name_conflict` and `tool_reference_unresolved` are tool-related error codes of the Claude API endpoint `POST /v1/messages/count_tokens`, which counts the tokens in a Message, tools included, without creating it. Each of the three is returned with HTTP status 400 and appears as the value of `error.details.error_code` in the response body.